**What does the `/v1/organizations/` path on api.anthropic.com do?**

*I inherited a repo whose scripts hit URLs under that path, and none of them send a prompt. What am I looking at?*

Those scripts use Anthropic's Admin API, which lives under `https://api.anthropic.com/v1/organizations/*`. It manages the Anthropic organization itself and does not send messages, which is why you see no prompts. It covers:

- members and roles, and invites
- workspaces and workspace members
- API keys
- rate limit reports
- usage and cost reports
- service accounts
- workload identity federation (WIF)
- customer-managed encryption keys (CMEK)

Expect your scripts to be doing jobs from that list, such as adding someone to a workspace or pulling a cost report. Any code that asks Claude for a response goes through the Messages API instead.